**I'm editing a skill, a command and a subagent in a folder I passed with `--add-dir`. Only the skill changes show up in my running Claude Code session. Is something broken? Also, one command has the same name as one in my project.**

Nothing is broken. Claude Code loads all three types from an `--add-dir` directory, but only one of them updates while the session runs:

- Skills in `.claude/skills/` load with live reload.
- Command files in `.claude/commands/` load without live reload.
- Subagents in `.claude/agents/` load without live reload.

As for the name clash, your project wins. If the added directory and the project each define a command with an identical name, Claude Code runs the project's version.